**Q: Would exponential backoff help with empty replies from `claude-opus-5-6`? I'd resend the conversation with its last turn attached until something comes out.**

It won't help, because the problem is the unchanged input. When a Claude Messages API response ends with `stop_reason: "end_turn"`, Claude has determined that its turn is complete. Sending that finished or empty response back with nothing added leaves it in the same position: already done, and staying done.

Change the conversation instead. First remove any text blocks placed immediately after tool results. If empty responses persist, add a continuation prompt in a new user message as a last resort. Skip that prompt while an async tool call is still running, and follow the async tools procedure for empty responses.